The custodian (for example Schwab) is one of the systems that the `/pre-meeting` skill in Anthropic's Claude for Financial Advisors plugin can read when building a client review prep doc. The skill describes it as the holder of the accounts and the legal record of what is in them. According to the skill, it computes nothing on top of that record: it gives no performance vs. benchmark, no target allocation and no drift.